Entries that share a TX Hash and an asset and carry very close timestamps look like duplicates, and the TRES Finance plugin for Claude Code directs Claude to flag them. Alongside that search, Claude should report how many entries exist, how taxable acquisitions compare with non-taxable ones in the Is Taxable column, how entries divide by Is Internal Transfer, and what the overall quantity and cost add up to. In the tres-report-analyzer playbook, this list belongs to the TRES Cost Basis Inventory report, type `COST_BASIS_INVENTORY`.